**`getAccessToken()` in the Zoom plugin's `ZoomWebSocketClient`**

The `getAccessToken()` method of `ZoomWebSocketClient`, the example class in the Zoom plugin's WebSocket connection reference (anthropics/knowledge-work-plugins), obtains a Server-to-Server OAuth token. It POSTs a form-encoded request to Zoom's token endpoint with a `Basic` header built from base64-encoded `clientId:clientSecret`, then stores the token and its expiry time.

```javascript
const credentials = Buffer.from(
  `${this.config.clientId}:${this.config.clientSecret}`
).toString('base64');

const response = await axios.post(
  'https://zoom.us/oauth/token',
  new URLSearchParams({
    grant_type: 'account_credentials',
    account_id: this.config.accountId
  }),
  {
    headers: {
      'Authorization': `Basic ${credentials}`,
      'Content-Type': 'application/x-www-form-urlencoded'
    }
  }
);

this.accessToken = response.data.access_token;
this.tokenExpiry = Date.now() + (response.data.expires_in * 1000);
```